Before writing any code for a ski resort's guest chatbot, the developer lists what Claude must do: look up lift status and check snow depth. A vendor hosts both actions as tools on a Model Context Protocol (MCP) server at a public URL. She had planned to build client code that relays every call.

The Claude API's `mcp_servers` parameter suits this case, since it lets Claude connect directly to remote MCP servers. It is the choice when the server is accessible by URL and tools are all that is needed.

Other requirements point to the MCP helpers of the Anthropic TypeScript SDK, imported from `@anthropic-ai/sdk/helpers/beta/mcp`, which convert MCP types to Claude API types. She should switch to them if the server runs locally, if the chatbot needs the server's prompts or resources, or if she wants more control over the MCP connection.